A banner reading "Use connect tokens for this tunnel" greets a developer at a 3D-printing bureau, whose link from Claude to the slicing server runs chart version `3.0.0-alpha`. Creating a token looks like the obvious next click, and colleagues worry about having to reconnect.

For an MCP tunnel in Claude Enterprise on a `3.0.0-alpha` release, the first action is to contact the Anthropic account team, before creating a token or upgrading. Alpha releases use different values and image names, so the steps come from that team.

The upgrade keeps the tunnel's ID, domain and connectors, which settles the colleagues' worry about new connector addresses. It can cut long calls, though, so the developer picks a time when no lengthy slicing requests are going through the tunnel.